**I've already got my project set up, and what I need is help getting the editor's configuration right and handling the callback. Which ONLYOFFICE Developer Tools skill deals with that level of detail?**

That is the job of `doceditor`. Within the ONLYOFFICE Developer Tools plugin for Claude, this skill gives guidance on the ONLYOFFICE Document Editor's own API contract, for v8.2.0+. It addresses embedding the editor through `DocsAPI.DocEditor`, putting together the `config`/`document`/`editorConfig`/`events` payload, and implementing the `callbackUrl`. Your two concerns map to the payload assembly and the `callbackUrl` work. The separate `doceditor-integration` skill is the one for generating a whole sample integration from scratch, so with an existing project `doceditor` is the closer match.